A Windows developer copies a macOS teammate's settings for a Java weather tool and shortens the file location to one relative to her project folder. Both choices need fixing. In Claude for Desktop's `claude_desktop_config.json`, the path to a Model Context Protocol (MCP) server's JAR must be absolute, and a Windows path is written with doubled backslashes in the JSON.

For the Spring AI Java weather server, the Windows entry reads:

```json
{
  "mcpServers": {
    "spring-ai-mcp-weather": {
      "command": "java",
      "args": [
        "-Dspring.ai.mcp.server.stdio=true",
        "-jar",
        "C:\\ABSOLUTE\\PATH\\TO\\PARENT\\FOLDER\\mcp-weather-stdio-server-0.0.1-SNAPSHOT.jar"
      ]
    }
  }
}
```

She replaces the placeholder folders with the full location of the JAR, keeping `\\` between them. On Windows the file sits at `$env:AppData\Claude\claude_desktop_config.json`, and Claude for Desktop is restarted after saving.